Agreeing on the accounting architecture before drafting any ERP rule is a required stage when mapping a crypto organization's transactions to its chart of accounts with the TRES Finance plugin for Claude Code. The conversation opens with inventory strategy, moves to income and expense strategy, then covers gain/loss and fee accounts, then which transactions to ignore, and ends with gaps in coverage. The instruction that opens this stage reads "Do NOT propose rules yet." It comes from Step 4, "Discuss with User (Architecture First)", of the plugin's `tres-erp-rule-suggestions` skill.